Taking over a team's monitoring setup, a new operations manager wants an inventory. She needs the lists into which dashboards are grouped, and she also wants to inspect a dashboard that was shared publicly, for which she has only its token.

The Datadog API has a separate endpoint for each, as the endpoint reference in the `datadog-api` skill of Anthropic's claude-tag-plugins repository records. Dashboard lists come from `GET /api/v1/dashboard/lists/manual`. A shared (public) dashboard is fetched by its token at `GET /api/v1/dashboard/public/{token}`.

```bash
curl "${DD_API}/api/v1/dashboard/lists/manual" \
  -H "DD-API-KEY: ${DD_API_KEY}" \
  -H "DD-APPLICATION-KEY: ${DD_APP_KEY}"
```

`${DD_API}` is the API host, for example `https://api.datadoghq.com`. An organization that is not on US1 substitutes its own site, such as `datadoghq.eu`.